# Review comments on a draft report built from Claude Code analytics

A colleague drafted a summary from the Claude Code analytics dashboard on Claude for Enterprise, with contribution metrics (public beta) enabled. These are the reviewer's notes on five sentences.

**Draft: "PRs with Claude Code are the PRs that Claude Code wrote."**
The threshold is much lower. A merged pull request qualifies if it contains even one line written with Claude Code. Also say which card you quote, since one shows the count and the other the share of all merged PRs.

**Draft: "The suggestion accept rate shows how often developers clicked approve."**
It is the share of Edit, Write and NotebookEdit permission decisions that ended in approval, and it includes approvals by a permission mode, rule or hook. It is not limited to manual approvals.

**Draft: "Lines of code accepted is the Claude Code output still in our codebase."**
Reword this. The metric totals lines added or removed by the Edit and Write tools in accepted edits. Rejected suggestions never enter it, but lines that someone deletes later stay in the total.

**Draft: "The appendix copies the Leaderboard chart to list all contributors."**
That chart stops at 10 users. Use its **Export all users** button to download a CSV file with contribution data for every user.

**Draft: "Code Review spend: see the same dashboard."**
Code Review has a dashboard of its own for review activity and spend. Point readers there.